The `revision` string is a value in a Model Context Protocol (MCP) extension's settings object that lets peers detect a mismatch. An Experimental or Beta extension should add it, or increment it, when it makes a breaking change. If `revision` is absent, the initial revision is meant. A peer that receives a `revision` it does not know should not enable the extension. In this capability fragment for a third-party extension, the identifier and the value are only examples:

```json
{
  "extensions": {
    "com.example/my-extension": {
      "revision": "2"
    }
  }
}
```